The policy-monitor skill in the ai-governance-legal plugin (anthropics/claude-for-legal) includes a check on the use case registry, the list of approved, conditional and never use cases kept in the plugin's CLAUDE.md. If entries were added to it directly since the last sweep, meaning not through an AI Impact Assessment (AIA), the skill tells Claude to check whether the AI policy reflects those approved categories.